# Decision guide: can this host go in a cloud identity entry?

The self-hosted Agent Proxy for Claude Code can let sessions use its own AWS or Google Cloud identity through a secrets file entry with `identity: aws_credentials` or `identity: gcp_access_token`. Each entry's `allowed_hosts` field lists where it can be used. Ask these questions about every candidate host.

**Does the service store secrets or keys?** Leave it out. On AWS, examples are Secrets Manager, Systems Manager, and KMS. On Google Cloud, examples are Secret Manager, Parameter Manager, and Cloud KMS.

**Is it an identity service or AWS CloudFormation?** These are excluded too. STS and IAM are examples of identity services.

**Will it run commands as whoever calls it?** Such a service stays off the list. Two examples are `cloudcli.googleapis.com` and `geminicloudassist.googleapis.com`.

**Is the host shared among APIs?** Skip it. `www.googleapis.com` is one such host, because several Google APIs are served from it.

A yes to any question above excludes the host in every configuration. That includes a proxy where `SELF_HOSTED_AGENT_PROXY_BLOCK_DANGEROUS_CLOUD_CALLS`, the environment variable for best-effort blocks on dangerous cloud calls, has been set.

**Does the service manage VMs, or deploy or run code?** Here the answer is conditional. EC2, Lambda, ECS, and Compute Engine can be listed, but only after the AWS permission limits or Google Cloud role limits have been applied to the proxy's identity. The identity must also be unable to do those things in any account or project that has the proxy, its identity, its secrets, a runner, or the orchestrator.

For example, a team that asks for AWS KMS and Lambda gets two different answers. KMS is never listed, and Lambda waits until the identity's AWS permissions are limited.